**Sent in the request, absent from the context**

Including a thinking block in a request doesn't guarantee that it stays in Claude's context. A thinking block holds reasoning from an earlier response, and a developer can pass all of them back. If the newest user message is anything other than a tool result, some models have the Claude API treat the conversation as though the earlier blocks had never been part of it. These are the models that strip earlier thinking by default: Claude Haiku 4.5 and, where platforms still offer them, Claude Sonnet 4.5, Claude Opus 4.1, Claude Opus 4 and Claude Sonnet 4.